A sales manager at a machine shop agrees to come down on price for a bracket order. Nothing about the part has changed, and she is tempted to type a smaller number over the total.

Claude for Manufacturing's quote-build skill rules that out. After a counter, it tells Claude to re-derive the affected lines instead of patching the total, working from the stored operation record, which is kept with the quote so that it can be re-priced without reopening anything. Because the price fell with no scope change, Claude is told to say that margin moved. A price counter never reopens CAD.

If the customer had sent a new drawing revision, that would not count as a counter. The job would go back to step 7 of the `rfq-to-quote` skill. Further detail on revisions is in `reference/revisions.md`.